**Q: How do I find out whether a line in anthropic-sdk-typescript came from the generator?**

Diff the file against the generator's own output. The CLAUDE.md in anthropics/anthropic-sdk-typescript says a commit the generator produced carries a `Stainless-Generated-From: <sha>` trailer, and a hand-written commit has none. That SHA is the generator's output for the commit, with no hand-written code in it. Find the latest SHA, fetch it, and diff:

```sh
git log -1 --grep='^Stainless-Generated-From: ' --format='%(trailers:key=Stainless-Generated-From,valueonly)'
git fetch origin <sha>
git diff <sha> -- <path>
```

Lines that appear only on your side are hand-written. If the line you want to change is in the generated commit, the fix probably belongs in the generator.